Minutes after a fitness app swapped Claude Sonnet 5 for Claude Sonnet 5.5, its meal-logging endpoint began failing every request with a 400 error. The endpoint insists that Claude always call a function that saves the meal, never answering in plain text.

That insistence is forced tool use, set through the `tool_choice` parameter with type `any` or type `tool`. At its launch on September 28, 2026, Claude Sonnet 5.5 (`claude-sonnet-5-5`) returned a 400 error for both types. It was one of five changes that could break code written for Claude Sonnet 5.

The app has to stop sending either type to Claude Sonnet 5.5, so a search of the codebase for `tool_choice` is the first step. Claude Opus 5.5 launched on September 22, 2026, with the same restriction, and Anthropic's guidance for that model was `auto` with strict tool use.